**If my project scores low on both impact axes in the Bio-Research problem-selection workflow, I'm supposed to go all the way back to ideation, correct?**

Correct. In the Meta-Framework of the Bio-Research plugin's scientific-problem-selection skill, impact assessment (Skill 3) has you select an optimization function and score the project on both axes. Scoring LOW on both is a red flag that returns you to Skill 1, the ideation step, to find a higher-impact angle. A second red flag from the same assessment is an optimization function mismatch. That one also returns you to Skill 1, where the task is to reframe the problem.